A museum's audio-guide backend reaches Claude through Google Cloud. The developer wraps every call in hand-written timers and ships the numbers to the team's OpenTelemetry collector, but each new code path needs another wrapper.

If the backend uses Claude Models on Google Cloud (Anthropic managed), the API can report on the requests itself. API tracing became available on that platform on December 15, 2026. Once a destination exists, the API exports spans, the records that make up a trace, for your requests to it.

Setup has two parts. The person doing it needs the `roles/claude.admin` role. With that role, they add an OpenTelemetry destination, either in the Claude Console or with the Admin API. Confirm which Google Cloud offering the backend calls before starting, since the December 15 announcement named the Anthropic managed one, and Google managed is a separate offering.